A cloud service keeps turning away a coding session's token, and integration developer Arjun suspects that it was addressed to the wrong recipient or had already run out.

The Compliance API lets him check both. A `ccr_agent_proxy_anthropic_oidc_token_minted` activity from `GET /v1/compliance/activities` describes a short-lived identity token minted by the Claude Code agent proxy. Its `target` is the credential's configured target, e.g. "aws", "gcp" or "direct", and the meaning of `audience` depends on it:

| `target` | `audience` |
|---|---|
| "aws" | the fixed token-exchange audience |
| "gcp" | the credential row's Google workload identity pool provider URL |
| "direct" | the row's configured audience |

The optional `token_expires_at` date-time gives the minted token's expiry. Arjun compares `audience` with what his service expects and `token_expires_at` with the time of the rejected call.